**Q: I'm the enterprise admin for our firm. Which Claude model was Anthropic's legal release built on, and how do we switch the new tools on?**

The updates in Anthropic's "Claude for the legal industry" release built on Claude Opus 4.7. At the time, Anthropic called it its most capable publicly available model for legal reasoning and long-document work. The new tools come in two kinds: MCP connectors, which link Claude to the software that legal teams rely on, and practice-area plugins, which package the tasks that lawyers run most often. Both are open source and available in Claude Cowork. Enterprise admins can enable them in their workspace settings.